Users of a mobile-game level tester report a puzzling bug: pressing Stop while the agent is writing up its findings works at once, but pressing it during a long simulation leaves the agent marked busy for a while.

Both results match how Claude Managed Agents (beta) applies a `user.interrupt`, the event that stops an agent while it runs. The delay depends on what the agent is doing at that moment. A model response in progress stops immediately. While tool calls are running, such as the one executing the simulation, the interrupt can take longer to apply.

During that wait, the session status stays `running` and the interrupt's `processed_at` timestamp stays `null` (`None` in Python). A "Stopping…" indicator suits this gap better than an error message. The app can clear it when the `user.interrupt` event shows up on the session's event stream, which happens after the agent applies the interrupt.